An online plant shop has Claude turn supplier spreadsheets into catalog entries. The instructions are one dense paragraph with "check the prices too" buried in the middle, and the developer finds imports where that check never happened.

These instructions belong in an Agent Skill, a folder whose `SKILL.md` file tells Claude how to do a task, and they should be written as a workflow. A workflow breaks a complex operation into clear, sequential steps. Clear steps prevent Claude from skipping critical validation.

The shop's paragraph could become:

```markdown
## Catalog import workflow

**Step 1: Read the supplier spreadsheet**

**Step 2: Map columns to catalog fields**

**Step 3: Validate prices**

Fix any errors before continuing.

**Step 4: Write the catalog entries**
```

The price check now has its own place in the order, along with an explicit instruction to resolve problems before moving on.